A request to Claude Opus 4.6 can set a fixed `budget_tokens` budget, include the interleaving beta, and still show no thinking between tool calls. On that model only adaptive thinking interleaves, so the beta changes nothing. Models that reject thinking type `"enabled"` (extended thinking, deprecated) are likewise unaffected by it, since their adaptive thinking interleaves with no beta at all. The Claude Platform beta in question is `interleaved-thinking-2025-05-14`.